Checking supported shipping lines, creating a new tracking request, inspecting a route or its transport events, and finding and monitoring ocean shipments and containers are all tasks that one plugin in the Claude marketplace says it helps with. That plugin is Terminal49, and this description of its abilities comes from its own marketplace listing on claude.com.